**Anatomy of a first request to the legacy usage endpoint**

One short cURL command returns an organization's daily Claude API usage for seven days. It calls the Usage and Cost API, a legacy API supported for Claude Console organizations; the Usage and Cost Analytics API (beta) is the choice for new integrations.

```bash
curl "https://api.anthropic.com/v1/organizations/usage_report/messages?\
starting_at=2025-01-08T00:00:00Z&\
ending_at=2025-01-15T00:00:00Z&\
bucket_width=1d" \
  -H "anthropic-version: 2026-10-21" \
  -H "x-api-key: $ANTHROPIC_ADMIN_KEY"
```

**The path.** `/v1/organizations/usage_report/messages` is the usage endpoint. It follows token consumption across the organization and can break it down in detail by model, by workspace, and by service tier.

**The range.** `starting_at` and `ending_at` are query parameters that bound the period. Here they span January 8 to January 15, 2025.

**The interval.** `bucket_width` decides how usage is aggregated into fixed time buckets. The command asks for `1d`, one bucket per day; the other accepted values are `1h` and `1m`.

**The version header.** The request sends `anthropic-version: 2026-10-21`.

**The credential.** The Admin API key travels in the `x-api-key` header. This endpoint belongs to the Admin API, so keys scoped to a single workspace, including workspace keys, don't work, and an individual Claude Console account can't create an Admin API key until it sets up an organization.

**One header to add.** When the command grows into an integration, set a User-Agent header, which helps Anthropic understand usage patterns:

```text
User-Agent: YourApp/1.0.0 (https://yourapp.com)
```

Claude Enterprise organizations can't call this endpoint, and Claude Platform on AWS uses the Usage and Cost Analytics API instead.